Autocomplete in Xcode offers no way to turn web lookups on for one conversation and off for another, and the developer of a real estate app is puzzled. Her neighborhood guide chat should search the web, while her mortgage chat should only run calculations.

She is looking at the wrong type. In Claude for Foundation Models, the beta Swift package that adds Claude to Apple's Foundation Models framework on the OS 27 betas, `serverTools` belongs to `ClaudeLanguageModel`. It is not set on `LanguageModelSession`, because that type is Apple's. Server tools are those that run on Anthropic's infrastructure, and a different set for each conversation calls for several model instances:

```swift
let guideModel = ClaudeLanguageModel(name: .sonnet5, auth: auth, serverTools: [.webSearch(maxUses: 5)])
let mortgageModel = ClaudeLanguageModel(name: .sonnet5, auth: auth, serverTools: [.codeExecution])
```

Both use Claude Sonnet 5 and the app's `auth` credential. Each chat passes its own instance as the session's `model:` argument.